**Q: With the beta header on, do my existing `role: "system"` messages start expiring by themselves? None of them set `clear_at`.**

No. In the Claude Messages API, a system message without `clear_at` gets the default, `"never"`. It renders, meaning the model receives its text, at its position on every request that includes it.

Expiry happens only when you ask for it with the other value, `"next_user_message"`. That makes the message turn-scoped: its text renders only while no `role: "user"` message follows it in `messages`. Turn-scoped messages are a beta feature and require the `mid-conversation-system-clear-at-2026-08-21` header.

```json
[
  { "role": "system", "clear_at": "never", "content": "Use metric units from here on." },
  { "role": "system", "clear_at": "next_user_message", "content": "Answer this turn in one sentence." }
]
```